# Windsor.ai for Social Ads: An Overview

Windsor.ai for Social Ads is a plugin in the Claude marketplace for working with paid social advertising. Its maker is Windsor.ai, and it lets a user create, change and report on campaigns from Claude, with the work passing through Windsor.ai. Five advertising platforms are covered: Meta Ads (which includes Facebook and Instagram), TikTok Ads, LinkedIn Ads, Pinterest Ads and Snapchat Ads.

The marketplace files the plugin under two categories, Marketing and APIs. Its developer tier is Verified, a label that means Anthropic has verified the identity of the developer. The plugin comes with a connector called Windsor Social Ads, which connects to mcp.windsor.ai.

What the plugin can build differs by platform, according to Windsor.ai's listing. Meta Ads has the longest list: campaigns, ad sets, ads and lead forms, along with three kinds of audience, namely website audiences, lookalike audiences and customer list audiences. On TikTok Ads the plugin creates campaigns, ad groups and ads. For LinkedIn Ads, the listing names company list audiences and ads made from existing posts.

Windsor.ai also describes a set of controls that go beyond creation. A user can set budgets, bids and targeting, and can pause or enable campaigns, ad sets and ads. Together with reporting, these functions make up the three verbs in the plugin's description: create, change and report.